Consider a Claude API conversation that runs for several turns with no user profile ID and then begins carrying one. The API can drop the thinking blocks from earlier turns at that point, and the same loss is possible when such an ID is removed or replaced by another. The risk applies when the ID on either side of the change belongs to a company that buys API access from you, meaning a user profile whose `access_type` is `passthrough`.